**Questions about files and artifacts in Chat and Cowork unified**

These answers apply to Enterprise plans using the new unified Claude experience, which admin settings call Chat and Cowork unified. Files and artifacts that come out of a conversation follow different retention rules.

**Does a document Claude gave me disappear with the conversation?**
Usually, if Claude gave it to you on or after October 8, 2026. Almost all such files, like documents and spreadsheets, are deleted along with the conversation, including when the organization's retention period removes it. A file survives if another conversation or project in the organization uses it.

**What about files from before that date?**
They may remain after their conversation has been deleted.

**Do artifacts follow the conversation too?**
Generally not. An artifact, even one Claude created inside a conversation, follows the organization's retention periods for private and shared artifacts, or its period for all data.

**Are there exceptions for artifacts?**
There are two. Artifacts published with a public link aren't deleted by those periods. Some artifacts, including Research reports and artifacts in some older conversations, are deleted with their conversation instead.

**The retention period just ended and the item is still there. Why?**
Deletion takes place after the period ends and isn't tied to an exact moment. Once deleted, the data is removed from Anthropic's back-end systems.

**Can anything be kept past deletion?**
Yes. As with chat, Anthropic may retain content flagged by its trust and safety systems, or content it is required by law to keep.